**Building and then handing off agent infrastructure: the Rakuten case**

Rakuten is a global technology company whose more than 70 businesses span e-commerce, travel, fintech, digital content and communications. Under a company-wide strategy it calls "AI-nization," Rakuten first used Claude Code to accelerate software development, then moved on to building AI agents that work alongside employees in every business function.

That second step required infrastructure. In a Q&A with Anthropic, Yusuke Kaji, Rakuten's General Manager of AI for Business, said the company had a strong early hunch that agents would need persistent compute, memory and storage in order to get past chat-based AI interaction. Its engineers put significant effort into building, from scratch, what reliable and scalable agents required. Kaji defended the decision as the right call at the time, since no one else had done it before. "When you are at the frontier, you are often solving problems that have no prior art," he said.

Rakuten later adopted Claude Managed Agents, Anthropic's suite of composable APIs for building and deploying cloud-hosted agents at scale. Kaji said that with Managed Agents handling scalability and reliability, running the agent execution layer was no longer Rakuten's core objective. The same engineering talent could be pointed at two things he considered differentiating: the agentic experience itself, and the safe, governed integration of agents with corporate systems. He also stressed speed: "We see value in accomplishing things in a week rather than a year."